A build-failure triage agent runs in a chat sidebar with room for one short status line. Its developer currently rotates canned phrases such as "Working..." and would prefer that the line reflect what Claude is really doing.

Two beta values of the thinking display setting in the Claude Messages API suit a small status area. The setting decides what text the streamed `thinking_delta` events carry.

With `"titles"` (beta), the deltas hold short thinking titles that say what Claude is working on, with at most one title in each delta. The sidebar can replace its line whenever a new title arrives.

With `"updates"` (beta), the deltas hold only the progress updates written between tool calls. Only some models write those updates, so the line has content only when the chosen model is one of them. Code should also expect deltas whose `thinking` string is empty.